**Two old variables that switch the checks off**

While auditing runner configuration, Ravi finds two environment lines that nobody remembers adding:

```
CLAUDE_CODE_AUTO_MODE_SERVER=0
CLAUDE_CODE_DISABLE_EXPERIMENTAL_BETAS=1
```

His Claude Code self-hosted runners (public beta on Team and Enterprise plans) have to be ready before February 16, 2027, because auto mode's checks are moving from Claude Code to the server. Both settings turn those checks off, so both should be removed.

The second has an exception. If a gateway or cloud provider needs `CLAUDE_CODE_DISABLE_EXPERIMENTAL_BETAS=1`, Ravi keeps it and sets `CLAUDE_CODE_AUTO_MODE_SERVER=1` in the runner's environment, or in managed settings if the betas variable is set there. That override doesn't work for sessions that call the Anthropic API directly or through `HTTPS_PROXY`; there, the betas variable is removed once any proxy accepts beta features.